**The token for our model gateway needs two scopes. How do I request both from self-hosted Claude Managed Agents, and what else can I adjust in that request?**

Separate them with a space in `inference.credentials.exchange.scope`. That setting shapes the request in which the server, using the `oauth_exchange` supplier, trades a signed assertion for a token.

```yaml
inference:
  credentials:
    exchange:
      token_url: "https://idp.example.com/oauth/token"
      grant_type: "urn:ietf:params:oauth:grant-type:jwt-bearer"
      scope: "gateway.invoke gateway.stream"
```

Any exchange requires `token_url` and `grant_type`. Like `scope`, three further settings under `inference.credentials.exchange` are optional. `encoding` is `form` unless you pick `multipart`. `params` maps names to values for at most 16 additional request parameters. `headers` adds request headers, and each of its values must be quoted. Both maps can be set only in the settings file.